**Reciprocal Rank Fusion (RRF)**

Reciprocal Rank Fusion, or RRF, is a technique for merging results from search methods that use different scoring systems. It focuses on the rank position of each result and not on its raw score. The Claude Academy course on Claude with Google Cloud's Vertex AI uses RRF in its hybrid RAG (retrieval-augmented generation) pipeline to combine vector search, which returns cosine similarity scores, with BM25 keyword search, which returns relevance scores. The output is a single ranked list of text chunks.